**Worked example: timing fields for a 30-minute build task in Claude Code**

An MCP server can answer a Claude Code tool call with an MCP task, a handle that Claude Code then polls with `tasks/get` until the work ends. It should do so only when the request carries the tasks extension. Suppose a remote build server has jobs that run for up to 30 minutes, and its author needs two numbers.

*Step 1: decide how long to keep the result.* One hour after the task finishes is the minimum, and longer is better where possible. A person can exit while a remote server's task is running and resume the session later, and Claude receives the outcome only if the server still knows the task. The author picks one hour.

*Step 2: compute `ttlMs`.* This field reports how long the server keeps the task, counted from creation. Thirty minutes of run time plus one hour of retention is 90 minutes, or `5400000` milliseconds. A server that keeps tasks with no time limit sends `null`.

*Step 3: pick `pollIntervalMs`.* The build runs longer than a minute, so a value from 10000 to 30000 fits and spares the server some status checks. A shorter job would use 2000, so that Claude gets the result sooner.

*Step 4: send both.* The two fields are in milliseconds and belong in the `tools/call` answer and in the `tasks/get` responses. The first answer looks like this:

```json
{
  "resultType": "task",
  "taskId": "build-7f3a9c2e",
  "status": "working",
  "createdAt": "2026-10-22T14:03:07Z",
  "lastUpdatedAt": "2026-10-22T14:03:07Z",
  "ttlMs": 5400000,
  "pollIntervalMs": 10000
}
```